**`--aws-sigv4` and `--user` for telemetry destination updates on Claude Platform on AWS**

The curl options `--aws-sigv4` and `--user` authenticate a call to the beta Update a Telemetry Destination operation on Claude Platform on AWS. The first signs the request with AWS SigV4, naming the region and the service `aws-external-anthropic`. The second supplies the AWS access key ID and secret access key, joined by a colon:

```bash
--aws-sigv4 "aws:amz:$AWS_REGION:aws-external-anthropic" \
--user "$AWS_ACCESS_KEY_ID:$AWS_SECRET_ACCESS_KEY"
```

These options take the place of the Bearer API key that the direct Claude API request sends.